Gary runs a neighborhood sports bar and writes the night's matchups on a chalkboard. His regulars follow both pro teams and college teams, and he has been hopping between several league sites to gather the schedule.

He can ask Claude instead. Among US professional leagues, Claude can look up data for the NFL, NBA, NHL, MLB, WNBA and MLS. For US college sports, it covers NCAA football, NCAA men's basketball and NCAA women's basketball.

A question such as "What NHL games are coming up?" or "What are the WNBA standings?" falls within that coverage. Depending on what Gary asks, Claude can return upcoming games, recent results, live scores, standings and rankings, or detailed game stats. The answers come as text on every platform, since sports data in Claude isn't shown as a visual widget.